**Briefing: four QuickBooks outputs that mislead or fail**

The data sources reference of the report-builder skill, part of Anthropic's small-business plugin, flags four QuickBooks outputs that Claude should not take at face value.

**Profit and Loss summary fields.** The summary's `totalExpenses`, `grossProfit` and `grossProfitMargin` report 0 or 100% even when the report has real rows. Revenue, expenses and net income therefore have to come from the rows themselves or from `monthlyBreakdown`.

**Accounts payable (AP) aging summary.** The reference describes a defect in this tool: vendor credits are netted into the aging buckets, and overdue totals come out negative. Claude is told never to use it. The replacement is the AP aging detail tool, `qbo_accounting_get_ap_aging_detail`, narrowed by `vendor_name` or `due_before`, with Claude sorting the returned rows into buckets itself.

**Unconstrained accounts receivable (AR) aging.** Here the problem is size. The reference says an aging call without narrowing arguments fails on any real book. For a mid-size ledger, the AR aging summary runs to well over a hundred thousand characters, which overflows the tool output limit and leaves nothing usable. A business with a few hundred customers should expect this as the normal outcome, so the AR summary is always constrained.

**Sales-by-customer summary.** Any customer with sub-customers or jobs underneath it gets two rows with an identical figure. One is the parent's summary row, and the other is labeled "Total for" followed by the same name. Both also show up in the report's own top-customer list. A naive reading places that customer in the rankings twice and overstates every concentration figure computed from the report.